**Why am I getting only 20 groups back?**

*Calling `GET /v1/organizations/rbac_groups` on our Claude Enterprise org. We have far more than 20 groups. Is 20 a hard cap?*

Twenty is the default page size and not a cap. The List RBAC Groups endpoint of the Claude API (beta, Claude Enterprise organizations only) takes an optional `limit` query parameter that sets how many items come back per page. Leave it out and you get `20`. You may set it anywhere from `1` to `1000`.

```bash
curl "https://api.anthropic.com/v1/organizations/rbac_groups?limit=1000" \
    -H 'anthropic-version: 2026-10-21' \
    -H "Authorization: Bearer $ANTHROPIC_API_KEY"
```

Since `1000` is the maximum for one page, any groups beyond that are fetched by passing the response's `next_page` token as the `page` parameter of the next request.